**Q: `createPlug` in TRES Finance: which arguments, which types, anything optional?**

As the `tres-recon-gaps` skill (TRES Finance plugin for Claude Code) writes the mutation, it has nine arguments and every one is required. The skill uses `createPlug` to post a one-time plug against a reconciliation gap and reads back the transaction's `id`, `identifier`, `platform` and `timestamp`.

```graphql
mutation CreatePlug(
  $hash: String!
  $platform: Platform!
  $timestamp: DateTime!
  $belongsToId: ID!
  $assetId: ID!
  $assetIdentifier: String!
  $amount: Float!
  $direction: Direction!
  $thirdPartyIdentifier: String!
) {
  createPlug(
    hash: $hash
    platform: $platform
    timestamp: $timestamp
    belongsToId: $belongsToId
    assetId: $assetId
    assetIdentifier: $assetIdentifier
    amount: $amount
    direction: $direction
    thirdPartyIdentifier: $thirdPartyIdentifier
  ) {
    transaction { id identifier platform timestamp }
  }
}
```

Three arguments are `String!` (`hash`, `assetIdentifier`, `thirdPartyIdentifier`), two are `ID!` (`belongsToId`, `assetId`), and the others are typed `Platform!`, `DateTime!`, `Float!` and `Direction!`.